`execute(self, context, name, input)` is the Python signature to override for hooks on an Anthropic SDK beta browser toolset driver. `name` identifies the member (browser operation), such as `"get_page_text"`, and `context.tool_use` carries the call's ID when it's present. `MyBrowser` is your driver class and `log` is your logger.

```python
class LoggedBrowser(MyBrowser):
    def execute(self, context, name, input):
        result = super().execute(context, name, input)
        call_id = context.tool_use.id if context.tool_use else "-"
        log.info("%s %s", call_id, name)
        return result
```

Use `configs` to disable members the driver can't serve, since the override counts all of them as implemented.